The maker of a board-game rules assistant has registered one Amazon S3 bucket for a tabletop publisher. Writing the request that sets up the publisher's workspace, he finds two storage fields and considers filling in one and leaving the other blank.

Both get filled, with the same bucket. When the Admin API creates a workspace for a customer-held bucket under Enterprise Frontier Safeguards (EFS) on Claude Platform, the storage fields are set like this:

| Field | Value |
| --- | --- |
| `safeguards_storage` | The bucket registered for the publisher |
| `transcripts_storage` | That same bucket |

The rule is identical for a Google Cloud Storage bucket. The call also needs a credential that can attach storage, which is different from the one used for customer onboarding calls. EFS is in beta, and during the beta the developer talks to the Anthropic account team before attaching a customer's bucket, because the attach can affect whether Transcripts and Safety Cases arrive in his organization's buckets.